**A store is attached, but the agent has no way to open it**

Attaching a memory store to a Claude Managed Agents session mounts a directory, and something still has to read the files in it. The agent handles them like the rest of its filesystem, which is why each access surfaces in the event stream as a regular `agent.tool_use` event and `agent.tool_result` event for the tool involved. Those tools come from the standard agent toolset, so turn it on when creating the agent. Memory stores are in beta, and Amazon Bedrock uses service-run memory tools in place of a mounted directory.